Claude in Chrome can work with internal dashboards, such as a finance team's Tableau view, a sales ops Looker dashboard, or another business intelligence (BI) tool. Claude can pull the numbers from the dashboard, download them to the user's computer, and use them as context for tasks in Claude Cowork, where it builds deliverables. If the dashboard requires authentication, the user logs in through the browser first, since Claude can't sign in for them.